Thinking in the Claude API is the work Claude does before it answers, and it adds no facts that Claude lacks. It therefore does not make every answer better. The feature is most useful where the result depends on steps, as in math or coding. If a fact is missing from what Claude has, thinking about the question does not supply it.